On a museum's website, captions generated by Claude show up under the wrong artworks. The developer submitted all the requests together and then paired the first result with the first artwork, the second with the second, and so on. That pairing by position fails because the Message Batches API in the Claude API returns a batch's results in any order. PHP SDK code has to match each result to its request on `$entry->customID`, the label given when the request was created.

```php
$messages = [];

foreach ($client->messages->batches->resultsStream($batch->id) as $entry) {
    if ($entry->result->type === 'succeeded') {
        $messages[$entry->customID] = $entry->result->message;
    }
}
```

If she sets each request's `customID` to a label tied to the artwork, the lookup finds the right caption. The property on a result entry is named `customID`.